Priyanka writes the logging layer for a data-analysis service built on Claude. Her dashboard lumps all tool calls together, and the team wants to separate the calls the model made itself from those triggered by a tool running on the server side.

The optional `caller` field on a `tool_use` block in the Claude Messages API records what invoked the tool. It has three variants:

```json
{"type": "direct"}
{"type": "code_execution_20250825", "tool_id": "srvtoolu_abc123"}
{"type": "code_execution_20260120", "tool_id": "<tool id>"}
```

`direct` marks an invocation directly from the model. `code_execution_20250825` marks an invocation generated by a server-side tool, and its `tool_id` matches `^srvtoolu_[a-zA-Z0-9_]+$`. The third variant, `ServerToolCaller20260120`, uses `code_execution_20260120` with a `tool_id`. Priyanka groups her logs by `caller.type`, and her code also handles blocks where `caller` is absent, since the field is optional.